Before connecting Azure workloads to the Claude API, check that you hold three sets of rights and one value. In the Claude Console, you must be able to create federation rules, federation issuers and service accounts. In the Entra tenant, you must be able to add an app registration with its service principal. In the Azure subscription, you must be able to assign managed identities or, on AKS, configure Entra Workload Identity. The value is your tenant ID (Azure portal, **Microsoft Entra ID → Overview → Tenant ID**). These are prerequisites for Workload Identity Federation with Microsoft Entra ID.